**What wording makes Claude Opus 4.8 sound more conversational? Our recipe-planning app is supposed to feel like chatting with a friend.**

Anthropic's example for products with a warmer or more conversational voice is this prompt line:

```text
Use a warm, collaborative tone. Acknowledge the user's framing before answering.
```

It is useful because Claude Opus 4.8 tends toward a direct, opinionated style by default, with minimal validation-forward phrasing and sparing emoji use. The first sentence sets the tone. The second asks the model to recognize how the user put the question, such as a mention of a hectic week, before it gives the answer. Since your app relies on a specific voice, add the line and re-evaluate your other style prompts against the Claude Opus 4.8 baseline.